**Q: A colleague told me the Sanity connector for Claude comes with about two dozen tools. Is that accurate, and what do they cover?**

Your colleague is right: the Sanity connector's page in the Claude marketplace lists exactly 24 tools. Judging by their names, they cover documents, schemas, projects, datasets, rules and documentation. Nine concern documents, for example `get_document` and `publish_documents`. Three concern schemas, such as `deploy_schema`. Eight relate to projects, datasets and configuration, including `create_project`, `list_datasets` and `add_cors_origin`. The remaining four are for rules and guidance: `get_sanity_rules`, `list_sanity_rules`, `migration_guide` and `read_docs`.